**What fields go in each tab entry, and do background tabs need to be sent again every time?**

In Claude's browser use tool (`browser_toolset_20260801`), the `tabs` array of a `browser_state` block describes each tab by `tab_id`, `title`, and `url`. Whenever you send the block, background tabs belong in it, because `tabs` is the whole set of tabs open once the call has finished, never a diff against an earlier result.

Exactly one entry must have `"active": true` if the array has any entries. An empty array is valid when no tabs are open.

```json
{
  "type": "browser_state",
  "tabs": [
    { "tab_id": "tab-1", "title": "Documentation", "url": "https://example.com/docs", "active": true },
    { "tab_id": "tab-2", "title": "Pricing", "url": "https://example.com/pricing" }
  ]
}
```